The tokenizer in Claude Mythos Preview and in Claude 4.7 and later models is newer than the one in earlier Claude models. A tokenizer encodes text into tokens, the smallest individual units that a language model processes. Given the same text, this newer tokenizer produces approximately 30 percent more tokens than earlier models do. The percentage is an approximation, so an exact figure should come from token counting run with the model that will be used.